A construction project coordinator keeps a spreadsheet of things that might go wrong, but the rows are uneven, and nobody can tell who is handling what. She wants a fixed set of columns. The risk-assessment skill in Anthropic's Operations plugin defines a format for a risk register, which is a record of risks with seven fields documented for each one.

Description says what could happen. Likelihood is High, Medium or Low, and Impact is also High, Medium or Low. Risk Level is Critical, High, Medium or Low. Mitigation states what is being done to reduce likelihood or impact. Owner names who is responsible for managing the risk. Status is Open, Mitigated, Accepted or Closed.

For a delayed steel delivery, she might record Medium likelihood and High impact, which the skill's matrix rates High, and name the site manager as Owner.